**Q: I enabled the kotlin-lsp plugin in Claude Code. That alone is enough to get jump-to-definition in my Kotlin code, right?**

Not quite, because two conditions have to hold. The kotlin-lsp plugin from Anthropic's claude-plugins-official repository must be enabled, and the `kotlin-lsp` executable must be on your `PATH`, the list of directories your shell searches for commands. Once both are in place, Claude Code can use four features in Kotlin files: go-to-definition, find references, hover information, and diagnostics. If you have only enabled the plugin, the next thing to check is whether the Kotlin LSP CLI is installed. The plugin's README gives this command for it:

```bash
brew install JetBrains/utils/kotlin-lsp
```

After that, confirm that `kotlin-lsp` is reachable on your `PATH`.